**Why would a feature deprecation policy care about SDK revision support at all? Aren't those separate topics?**

They are separate policies, but one depends on the other in practice. MCP's SEP-2596 (the Specification Feature Lifecycle and Deprecation Policy, created 2026-04-17) sets a minimum twelve-month window between a feature's deprecation and its removal, and its Tier 1 SDK obligations put the deprecation warning into official SDKs. Whether users ever get to observe that window depends on how long Tier 1 SDKs support each specification revision. When support covers too few revisions, someone upgrading an SDK might miss the period when the feature was marked Deprecated. SEP-2596 flagged this dependency as an open question and assigned the support-window policy to an amendment of SEP-1730, the SDK tiering system.